# Worked Example: Climbing on a Skill File

A team's Claude-powered agent reads a skill, an instruction file that explains how to convert spreadsheet exports. They want to improve it with `/claude-api hillclimb`, which edits the app and re-runs a fixed eval round after round.

**Wiring.** The first decision is how the skill reaches the model while the eval runs. Appending it straight into the system prompt isolates one question: is the content good? Loading it through the app's real skill-discovery path adds a second: does the model find the skill and use it? Either setup is valid, but the two measure different things. The team cares about discovery as well as content, so they choose the real path and confirm that the eval runner loads the skill that way.

**Diagnosis.** Each round, a model reads the transcripts and proposes a change. Nothing requires this reader to be the model under test. The team assigns a stronger model to the job, which is often worth doing, and leaves the tested model alone.

**The proposed edit.** Suppose the transcripts show repeated mistakes in date parsing. One candidate fix is another paragraph of instructions. A second is a small helper script that does the parsing, plus a worked example of calling it. Changes in a hill-climb need not be prose, and the rule is to write the script, snippet or example whenever it would guide the model better than more instructions. The team judges that it would here and adds the script to the skill.